ZDR, short for zero data retention, does not cover memory stores in Claude Managed Agents, the beta feature that lets agents keep text documents across sessions. The feature is classified as not eligible, and only one case falls outside that: self-hosted Managed Agents under Legacy ZDR. Sessions themselves are stateful resources, so a session's transcript persists until you delete it.